`managed-agents-2026-04-01` covers the step of attaching a memory store to a session in Claude Managed Agents. A memory store is a beta collection of text documents that persists across sessions, and attaching one goes through a session endpoint, so it uses the header that all session endpoints use. Memory store endpoints themselves take `agent-memory-2026-07-22`, except on Amazon Bedrock, where memory store requests use `managed-agents-2026-04-01` as well and the memory header must not be sent.